An organization using AD FS may identify its relying party with a `urn:…` value instead of a web address. Third-party (3P) Claude Desktop deployments have been able to use such an identifier since v2.9939.2, released on 2026-09-24, and it is passed along unaltered. The value goes in `inferenceIdpOidc.resource`, or in `inferenceGatewayOidc.resource` for an existing gateway configuration. Any identifier with its own non-web scheme qualifies, while URLs and scheme-less values are handled as they were before.